**Following one object under `media/` through an EFS bucket**

With customer-owned storage for Enterprise Frontier Safeguards (EFS, in beta), Anthropic works in your Amazon S3 bucket through separate IAM roles. Tracing what can happen to a single object under `media/` shows how four of them divide the work.

*Arrival.* The object is Sealed Safety Data, so it comes in through `ingest`, the role that writes under `slab/` and `media/`. On the bucket's KMS key, `ingest` holds `kms:GenerateDataKey` and `kms:Decrypt`.

*Retrieval.* A different role, `read`, exists for reading. It reads and lists three prefixes, `slab/`, `media/` and `slab-manifest/`, and its only key permission is `kms:Decrypt`.

*Upkeep.* The `maintenance` role can both read and write objects in those same three prefixes. It lists them along with `inventory/`, reads the inventory reports and the bucket's configuration, and can list unfinished multipart uploads anywhere in the bucket. Like `ingest`, it has `kms:GenerateDataKey` and `kms:Decrypt`.

*A delete marker.* `maintenance` may add a delete marker to the object. That is its limit, because it never removes an object version.

*Permanent removal.* Deleting the versions for good takes `media-erasure`. This role lists `media/`, permanently deletes object versions there, and does nothing more. It has no permission on the KMS key at all.

An object under `slab/` or `slab-manifest/` can receive a delete marker from `maintenance` too, but those prefixes lie outside the scope of `media-erasure`.

The other three roles handle other prefixes. Of those, `transcripts` and `review` get `kms:GenerateDataKey` and `kms:Decrypt`, and `verify` gets those two plus `kms:DescribeKey`.